# Upgrade checklist: raising the executor from Claude Opus 5 to Fable or Mythos

In the Claude API advisor tool (beta), the advisor (the tool's `model`) must be at least as capable as the executor (the request's `model`); otherwise the API returns `400 invalid_request_error`. Each step up in executor therefore shortens the list of usable advisors. Work through these checks for the step that you are taking.

**Step 1: among `claude-opus-5`, `claude-opus-5-5`, `claude-opus-5-6`, `claude-fable-5` and `claude-mythos-5`**

- [ ] An advisor from these five stays valid. They advise every supported executor apart from the 5.1 and 5.2 releases of Fable and Mythos.
- [ ] If the advisor is Claude Opus 5.6, confirm that the organization meets its data retention requirement. Where it doesn't, the request returns a 400 and `claude-opus-5-5` is the replacement.

**Step 2: to `claude-fable-5-1` or `claude-mythos-5-1`**

- [ ] Replace the advisor with one of four: `claude-mythos-5-2`, `claude-fable-5-2`, `claude-mythos-5-1` or `claude-fable-5-1`.
- [ ] A 5.1 advisor can also serve your older executors, since only the two 5.2 executors refuse it.

**Step 3: to `claude-fable-5-2` or `claude-mythos-5-2`**

- [ ] Set the advisor to `claude-mythos-5-2` or `claude-fable-5-2`. Anything else, a 5.1 model included, returns a 400.
- [ ] Adopting one of these two early covers all steps, because no other advisor is accepted by every executor.

**At every step**

- [ ] Remove any forced `tool_choice`, the request setting that compels a tool call, if the new executor is `claude-opus-5-5`, `claude-opus-5-6`, or Fable or Mythos 5.1 or 5.2. These reject it, as do `claude-sonnet-5-5` and `claude-sonnet-5-6`. Ask for the advisor consultation in the prompt instead.
- [ ] Change the advisor's `model` only in new conversations.